A customer success lead has spent months writing down how her team analyzes feedback, and she is tired of repeating those preferences halfway through long jobs. With a newer model available, she wonders whether the preparation is still worth keeping.

Anthropic says it is. Prompting best practices, providing context, and building skills still matter with Claude Fable 5, and Anthropic says the model performs even better with them in place. Skills capture repeatable processes such as weekly team updates, sales call prep, or customer feedback analysis. What changes is the reminding. According to Anthropic, Claude Fable 5 applies a user's context, preferences and skills across entire tasks, even those that take days to complete, while previous models may have lost track over long stretches and needed reminding. She should keep her skills and context in place in Claude Cowork and expect to repeat herself less.